**Q: One request, two extras: a follow-up the user typed mid-run and a notice from my own app. Model is Claude Sonnet 5.5. How do I lay these out?**

Keep them apart. On Claude Sonnet 5.5, and likewise Claude Haiku 5.5, the Claude Messages API layout puts the user's input in the `user` message that carries the tool results, as a `text` block following the last `tool_result`. Your application's notice goes in a system message after that:

```json
[
  {
    "role": "user",
    "content": [
      { "type": "tool_result", "tool_use_id": "toolu_01", "content": "12 passed, 0 failed" },
      { "type": "text", "text": "Also update the changelog before you finish." }
    ]
  },
  { "role": "system", "content": "The remaining token budget is now 20,000 tokens." }
]
```

A notice and the user's words must never share a block.